**My record says k=ecdsap384 and mcp-publisher login keeps failing**

*Published the TXT record with `k=ecdsap384`, and `dig` shows it correctly. I run `mcp-publisher login dns` with my domain and no algorithm flag. Doesn't the tool pick that up from the record?*

You need to set the flag yourself. `--algorithm` defaults to `ed25519`, so without it your login disagrees with the `k=` field of the proof record (the published `v=MCPv1; k=...; p=...` line), and the official MCP Registry, now in preview, rejects the verification. Set `--algorithm` to `ecdsap384` so the two match. The same rule holds for `mcp-publisher login http` when the `mcp-registry-auth` file declares `k=ecdsap384`.

After rerunning, compare the printed `Expected proof record:` line with the published record. Both `k=` and `p=` should match.